An invoice-parsing service lumps every failed Claude call under one alert called "encryption problem." The on-call developer can't tell whether to review key permissions or to look at connectivity.

In a workspace that uses a customer-managed encryption key (CMEK), a Messages API request can return one of three errors, and they carry two meanings:

| Error | Meaning |
| --- | --- |
| `cmek_key_disabled` | The key management service (KMS) refuses Anthropic. |
| `cmek_key_network_blocked` | The KMS refuses Anthropic. |
| `cmek_key_unreachable` | Anthropic can't reach the KMS. |

Splitting the alert along that line separates refusals from reachability trouble. The distinction also matters for organization webhooks (beta, Claude API): a refusal starts the `external_key.failed` event, while a KMS outage or timeout isn't a refusal and might produce no event. The service should alert on all three errors.